Suppose an application already records its own OpenTelemetry spans and wants each span from the Anthropic TypeScript SDK to show up as a child of them. That nesting relies on a globally registered context manager, set up as its own step alongside the tracer provider. Import `context` from `@opentelemetry/api`, then give its `setGlobalContextManager` method a new `AsyncLocalStorageContextManager`, which lives in the `@opentelemetry/context-async-hooks` package.

```typescript
import { AsyncLocalStorageContextManager } from "@opentelemetry/context-async-hooks";
import { context } from "@opentelemetry/api";

const contextManager = new AsyncLocalStorageContextManager();
context.setGlobalContextManager(contextManager);
```